Before a monthly review, a marketing analyst at a bicycle shop chain has two questions to answer. How did the company's social accounts do overall in March compared with April? And which individual posts drew the most response?

Both can be put to Claude once the Buffer plugin is connected. Buffer, a social media planning, scheduling and analysis tool listed in the Claude Marketplace, lets a user ask Claude to check what is performing. The measures its listing names are reactions, comments and reach. They can be viewed in two ways: across channels and date ranges, or post by post. For the first question, the analyst asks Claude for reactions, comments and reach across the channels for each month. For the second, he asks for the same measures one post at a time.